**Upstream errors that tell the caller how to recover**

"Rate limit exceeded. Wait a minute before making more requests." is the kind of message an MCP server should produce when its upstream API fails: it states the way to recover. The mcp-builder skill's guide for v2 of the MCP TypeScript SDK recommends such wording for HTTP statuses and for timeouts. Calling code may also need to tell a 404 apart from a 401 or a 429, so the status is retained on the error. In the guide's example the wording comes from `httpErrorMessage`, and the error carrying both message and status is `ApiError`, raised by `if (!response.ok) throw new ApiError(response.status);`.